Three values have to be pasted into `src/create-slides.ts` in Anthropic's slide-deck workshop: `ENVIRONMENT_ID`, `AGENT_ID` and `WORKSPACE_ID`. They are the IDs returned when the cloud environment and the agent are created from YAML with the `ant` CLI. The environment comes from `ant beta:environments create < resources/workshop-pptx.environment.yaml`, and the agent comes from `ant beta:agents create < resources/agent.yaml`. This creation step opens the run instructions of the Eval-Driven Agent Development workshop in the cwc-workshops repository.